An editor's tidy-up pass over a crossword app shortened every list to square brackets, and now the project stops with error CS9174 on the line that builds the solver's message to `claude-opus-5-6`. Oddly, the brackets around the message list a few lines up compile without complaint.

In the Claude API C# SDK, a `UserMessageParam` made of content blocks takes a `List<ContentBlockParam>` in `Content`, and a bare `Content = [...]` there triggers CS9174. The fix is to name the list type, with `using System.Collections.Generic;` at the top:

```csharp
Messages =
[
    new UserMessageParam
    {
        Content = new List<ContentBlockParam>
        {
            new ImageBlockParam { Source = new UrlImageSource { Url = "https://example.com/grid.jpg" } },
            new TextBlockParam { Text = "Give a hint for 4 across." },
        },
    },
],
```

Square brackets remain right for `MessageCreateParams.Messages`, as shown, and for `SearchResultBlockParam.Content`.